**How To: Build a Robotics Training Scene with Custom Universe**

Custom Universe, the third-place project at Anthropic's Claude Opus 4.8 Build Day hackathon in June 2026, is a real-time engine that converts one phone photo into an editable, photorealistic 3D scene. Its intended users are robotics labs, which need large volumes of synthetic data to train robots for specific tasks and settings.

A lab's workflow looks like this:

1. **Capture the object.** Photograph an item such as a chair, or scan a machine from a factory floor.
2. **Drop it into a scene.** The captured item becomes a 3D object that you can place.
3. **Arrange and restyle.** Drag objects into position and change their look with a text prompt. The rendered image updates in real time.
4. **Generate data.** Use the scene to produce data for fine-tuning a robotics model for that exact environment.

Building such a setup usually means hiring physicists and engineers to handle the physics and collision geometry. Custom Universe offers arrangement by dragging instead. Precise placement, such as nudging an object 30 centimeters across a kitchen counter, was a feature the team planned to add as of June 2026.

The tool is free to use and relies on open-source models and algorithms. According to the team, users can run it on their own GPUs.

Its two builders met at the hackathon. Mauricio Pereira, an MIT robotics graduate who runs Coat Robotics, brought a problem he knew firsthand: robotics still lacks training data, and synthetic environments are hard to build. Jake Stevens, a Rochester Institute of Technology computer-vision graduate, runs Luminal, a startup focused on speeding up AI models. The scene builder began as a side project he had wanted to try.